Compliance API setup starts with enabling Anthropic's Compliance API for your organization. After that, you create a key of one of two types: a Compliance Access Key, which carries scoped permissions, or an Admin API key. The key goes in the `x-api-key` header on requests to `https://api.anthropic.com`. Organizations on Claude Platform on AWS or Claude Models on Google Cloud (Anthropic managed) do not create these keys. They use their platform's credentials and base URL.